**Q: Our company is on Claude Enterprise. A colleague told me that means we already have Claude Design. Is that true?**

Your colleague is right, according to Anthropic. The page for its on-demand webinar "Getting Started with Claude Design" states: "If you have Claude Enterprise, you already have Claude Design." Anthropic presents Claude Design as a way to build a polished, on-brand deck, one-pager or prototype. On the same page, it says that most teams just don't know when to use Claude Design, or haven't done the one setup step that makes outputs follow their brand guidelines, which is importing the company's design system.